`diagnostics` is the Anthropic Python SDK argument that requests cache diagnostics, the Claude API comparison that locates prompt cache divergences. Both `client.beta.messages.create(...)` and `client.beta.messages.stream(...)` take it, next to `cache_control={"type": "ephemeral"}`, which enables prompt caching. Below, the second call keeps `model` and `system` unchanged and references the first response.

```python
import anthropic

client = anthropic.Anthropic()
SYSTEM = "You are an AI assistant reviewing a manual. <document>...</document>"

r1 = client.beta.messages.create(
    model="claude-opus-5-6",
    max_tokens=1024,
    cache_control={"type": "ephemeral"},
    system=SYSTEM,
    messages=[{"role": "user", "content": "Outline chapter 1."}],
    diagnostics={"previous_message_id": None},
)

r2 = client.beta.messages.create(
    model="claude-opus-5-6",
    max_tokens=1024,
    cache_control={"type": "ephemeral"},
    system=SYSTEM,
    messages=[
        {"role": "user", "content": "Outline chapter 1."},
        {"role": "assistant", "content": r1.content},
        {"role": "user", "content": "Now outline chapter 2."},
    ],
    diagnostics={"previous_message_id": r1.id},
)
```